**Q: MCP client metadata document rejected as invalid. JSON parses fine. What else is checked?**

Two matches have to hold for the metadata document that a Model Context Protocol (MCP) client hosts to identify itself.

First, the document's `client_id` must be identical to the URL where the document lives, including any trailing slash. A slash present in one place and missing in the other breaks the match.

Second, the redirect URI in the request must appear in the document's `redirect_uris`. Watch the port here. Authorization servers should accept any port for a loopback IP address such as `127.0.0.1`, but some compare the port too, so list the redirect URI with the port that the client actually uses.